**How an aggregator learns that an MCP server was deleted**

A server that has been deleted in the MCP Registry (in preview) can show up when a downstream copy is refreshed incrementally. The service holding that copy, called an aggregator, should write the changed status into its local data, just as it does for other changes. Deletions arrive this way because deleted servers are part of the incremental results that `GET /v0.1/servers` returns when it is called with `updated_since`.